The canva-accessible-layout skill is part of Canva Design Skills - Automations.app, a plugin in the Claude marketplace made by Automations.app. It audits a Canva layout on four points: readable text, contrast, structure and alternatives. Accessibility is one of the areas that the plugin's twelve independent Canva design workflows cover, alongside briefs, brand kits, social assets, ads, presentations, templates and export.